To check how a published MCP server is doing in the Claude Connectors Directory, a provider looks at two things: the server's health and how much it is used. Both appear after publication, in the same place the provider used to submit the server for review. That place is the developer portal dashboard, found at claude.ai/directory/manage.